**Learning that background work has finished (TypeScript Agent SDK)**

A `run_in_background` Bash command, a Monitor watch and a background subagent are all background tasks, and each can complete, fail or be stopped. A TypeScript Agent SDK app hears about any of these endings through a system message whose subtype is `"task_notification"` and whose `status` reads `"completed"`, `"failed"` or `"stopped"`. That message's type is `SDKTaskNotificationMessage`.

```typescript
import { query } from "@anthropic-ai/claude-agent-sdk";

for await (const message of query({ prompt: "Hello" })) {
  if (message.type === "system" && message.subtype === "task_notification") {
    console.log(message.task_id, message.status);
  }
}
```